`client.Messages.Create` in the Anthropic C# SDK fails when the request references a Claude Files API file that has expired. A file gets an expiry through `ExpiresInSeconds` at upload, from 3,600 to 7,776,000 seconds, and the value can't be changed afterward. For example, a PDF uploaded with `ExpiresInSeconds = 3600` expires after 1 hour, and a message sent two hours after the upload with that file's ID in a `FileDocumentSource` fails.